**In the Zoom plugin's iOS example I assumed you join the Video SDK session first and assign the delegate afterwards. Correct?**

No, it's the other way round. The iOS Session Join Pattern in the Zoom plugin for Claude (anthropics/knowledge-work-plugins) completes two setup steps on the `videoSDK` object before joining. It calls `try videoSDK.initialize(with: initParams)`, then sets `videoSDK.delegate = self`, and only after both does it call `videoSDK.joinSession`:

```swift
try videoSDK.initialize(with: initParams)
videoSDK.delegate = self

try videoSDK.joinSession(
  sessionName: sessionName,
  userName: userName,
  token: token
)
```

So by the time the join call is made, the SDK is initialized and the delegate is in place. The `token` argument comes from a fetch made earlier in the same function.